**Ending saved text on a whole word in Python before resuming Claude**

Before resuming an interrupted text reply from the Messages API (possible this way on Claude 4.6 and later models), a Python app wants three things: the saved text minus its final word, the whitespace that stood before that word, and an exit when too little arrived. With everything received so far in `partial`, the error handler gets them from `rsplit(maxsplit=1)` and one slice. `gap` may hold a line break as well as a space. When `len(parts) < 2`, resuming makes no sense, and the caught error is raised again.

```python
# Inside the except block that catches the interruption:
parts = partial.rsplit(maxsplit=1)
if len(parts) < 2:  # one word or less
    raise

saved, last = parts  # saved: text without its last word
gap = partial.rstrip()[len(saved) : -len(last)]
```